**Worked Example: Building a Webinar Invite List with Claude**

This case comes from "How Anthropic's business development team uses Claude to run inbound and outbound at scale," an article published August 7, 2026 under Claude Cowork. John Albert, a business development rep at Anthropic, wrote it to show how his team researches account books, drafts customer replies, and addresses ad-hoc requests that once queued behind data teams. The webinar request is one of those ad-hoc cases.

**The request.** An account executive flagged an upcoming Claude Code for Data Engineering webinar and asked Albert to find accounts in the executive's book that would be interested in attending.

**The tool choice.** Albert wrote, "I don’t have a skill for that, but for this type of request a prompt was enough."

**What Claude did.**

1. It checked usage data and CRM history across the book.
2. It scored each account against the team's ideal customer profile (ICP).
3. It flagged the best fits, along with contacts worth inviting.

**The ICP in recurring work.** The team's ICP also appears in a standing workflow, the prospecting skill that runs overnight as a scheduled task. For that skill, Claude connects to Salesforce, sales tools like Apollo and Common Room, Gong, and the data warehouse. It carries out deep research and then validates the research against outbound guidance and ICP criteria that the team has curated. Albert says these pieces add context that helps Claude work more like a business development rep at Anthropic.

**The contrast.** The overnight skill is a scheduled task covering Albert's entire book, whereas the webinar list answered one executive's request with a prompt.